Hannah cloned her team's payments repository an hour ago. When she follows the dashboard's investigation link, Claude Code opens with the correct prompt, but it is sitting in her home directory and not in the project.

The dashboard uses a Claude Code deep link, a `claude-cli://` URL, and names the project with the `repo` parameter:

```text
claude-cli://open?repo=acme/payments&q=review%20open%20PRs
```

The `repo` parameter only resolves to clones that Claude Code has already seen. Hannah has never run Claude Code in her fresh clone, so it has no path recorded, and the session opens in the home directory.

There are two fixes. Hannah can run `claude` once inside the clone so that Claude Code records its path, then click the link again. Alternatively, whoever maintains the link can switch it from `repo` to the `cwd` parameter and give it an absolute path.